A plugin that changes what Claude Code does, or that draws its own UI, is called a mod in the Anthropic DevRel team's playground repository. Plugins of this kind are collected in `claude-code/mods/` within anthropics/claude-code-playground on GitHub. They are shared as-is among the team's personal setups, and the repository is not an official Anthropic product.